**Strip-and-retry in preserved thinking**

Strip-and-retry is client logic that removes `thinking` blocks from a Claude API request and sends the request again. Done without keeping a record of what was removed, it is a known cause of chain-check failures in preserved thinking, reported as `predecessor_missing` or `predecessor_reordered`. If a strip is forced, it has to meet two conditions: it is deterministic, and it is recorded, so that later requests replay it identically. The blocks that remain should still form a contiguous window of the original sequence.